**`aws:SourceAccount` in EFS bucket and key policies**

`aws:SourceAccount` is a value set in two places when preparing storage for Enterprise Frontier Safeguards (EFS) on Amazon Bedrock: the S3 bucket policy and the KMS key policy. Its value is the AWS account ID of the platform, the company that serves Claude to end customers through Bedrock. It is not the end customer's account ID. The rule applies to whoever holds the bucket and key, including an end customer who creates them.